Sending `speed: "fast"` to every model is unsafe on Anthropic's own Google Cloud platform, because the outcome depends on the model. With Claude Opus 4.6 the request fails with a 400. With Claude Opus 5 the feature is absent, since that model gets fast mode solely on the Claude API (Messages and Managed Agents). Messages API requests to Claude Fable 5.2, Claude Mythos 5.2 or Claude Opus 5.5 do get it. Any other model on Claude Models on Google Cloud (Anthropic managed) is unverified, so test its fast mode first.